Say a platform wants to give Example Co access to Claude with Enterprise Frontier Safeguards (EFS), a beta feature, through Claude Models on Google Cloud (Google managed). Before creating a user profile for Example Co, the platform has to establish for itself that the company qualifies. If Example Co turns out to be missing, the next move is a conversation with the Anthropic account team. The reference for that lookup is a download from Anthropic, the eligibility list.